**Why Claude asks again before pushing a TRES match to the ERP**

Once a matched transaction is synced, it shows up in the connected ERP, and reversing that is harder than reversing the match between the transaction and its invoice or bill. Claude therefore asks every time whether to sync to the named ERP now, and goes ahead only on an explicit yes. The entity type from the match call is reused as `entitySourceType`. The `tres-invoice-bill-matching` skill of the TRES Finance plugin for Claude Code places this gate in front of `syncSpecificTransactions`:

```graphql
syncSpecificTransactions(transactionIds: $txIds, entitySourceType: $entityType) { status }
```